Whether large language models could support an ambitious product vision was at first an open question for one team building a visual workspace, co-founder Stephen Chau said. The team evaluated various models, and its customer case study on claude.com reports that Claude consistently outperformed the alternatives in that testing. After the evaluation, the company, Cove, selected Claude and built its product on Claude 3.5 Sonnet and Claude 3 Haiku.